**Odd one: I cleaned up some old agents, and now a scheduled deployment shows as archived, yet there's no failed run in its history. What happened?**

This is expected behavior for scheduled deployments in Claude Managed Agents (beta). Removing the agent that a deployment runs archives the deployment, and the timing depends on how you removed it. Archiving the agent archives the deployment as part of that same operation. Deleting the agent has a delayed effect: the next scheduled trigger finds the agent missing and archives the deployment at that point. In both cases no deployment run (the record normally written for each trigger attempt) is created, which explains the empty history. Archiving is terminal, so the schedule has ended and that deployment can't be modified.